**Sorting AI review findings by what they check**

A pull request can go wrong in its logic, in its security, or in its fit with what was planned, and an AI reviewer can be asked to look for each separately. Logic errors, broken edge cases and subtle regressions fall under a Bugs pass. Injection risks, authentication gaps and PII in logs belong to a Security pass. A Compliance pass asks whether the change matches `spec.md` (the spec), `plan.md` (the implementation plan) and the design principles. Each finding carries the tag of its pass. This three-pass scheme comes from the sample REVIEW.md in Louis Claxton's "The AI-native SDLC playbook", published by Anthropic on August 21, 2026.